**Verifying a sandbox pod's token on the claim path**

A sandbox pod on the claim path proves its identity to `cma-dispatcher` by presenting a projected service-account token. Anthropic's dispatcher, which hands work items from a CMA environment to those pods, checks the token through a Kubernetes TokenReview when it runs with `-claim-mode sandbox_claim`. The namespaced Role alone does not cover that call. The operator also has to provide a ClusterRoleBinding, and the role that it binds is `system:auth-delegator`.